**Q: My app is built on the Agent SDK and gets a 400 saying Claude Code is too old for the model. I never installed Claude Code on that server. What do I update?**

Upgrade the Agent SDK package, then restart your application. The package bundles a Claude Code binary, and the API checks the version reported by whichever binary made the request. When that bundled binary is below the minimum for a model or for your organization, you get the 400 with error code `claude_code_version_too_old`.

If you ship your app as a compiled single-file executable, you must rebuild the executable as well. These steps apply outside a self-hosted environment.